**After Claude moved into a worktree, where does Claude Code file the session? I assumed it stays recorded under the folder I launched from.**

The transcript travels with the session. When Claude enters a worktree that Claude Code created with git, Claude Code records the session under its new working directory, which is the worktree. That is the same handling you get when you change directory with the `/cd` command, and it is why `/desktop` and `--resume` find the session there. Leaving works in reverse: when Claude exits the worktree, Claude Code moves the transcript back the same way. Note the condition, though. This behavior applies to worktrees that Claude Code itself created with git.